# Operator's log: the week after a database restore on Docker Compose

These entries come from a Docker Compose deployment of self-hosted Claude Managed Agents that rolled back to 0.18.0 by restoring a database backup. Idle cleanup is the feature that deletes a session's `/workspace` files once the session has been idle for a set time.

**Before the rollback.** `.env` had no `CMA_SANDBOX_WORKSPACE_KEEP` line, so the 7-day default applied. Added `CMA_SANDBOX_WORKSPACE_KEEP=0` to both releases' `.env` files to turn cleanup off.

**Monday the 3rd.** Restore finished. Our usual idle limit has to pass once, counted from the restore, before cleanup can return. Seven days from today is Monday the 10th. Release 0.18.0 is later than 0.17.x, so the rule about staying off until the next upgrade doesn't affect us.

**Thursday the 6th.** Got a request to switch cleanup on early. Declined, because only three of the seven days have passed.

**Monday the 10th, morning.** The wait is over. Sessions kept accumulating idle time all week even though cleanup was off, so any session already past 7 days can lose its `/workspace` files within minutes of the change. Copied the files that we want to keep before touching anything else.

**Monday the 10th, noon.** Deleted the `CMA_SANDBOX_WORKSPACE_KEEP` line from the 0.18.0 `.env`. We had added it only for the rollback, so removal is the right edit. A value recorded earlier would have been written back instead.

**Monday the 10th, evening.** Held off until the last running session finished, because applying the change stops running sandboxes. This stack has no extra Compose files and no custom project name, so the terminal needed only the `unset`. Ran this in the 0.18.0 Compose directory:

```bash
unset ANTHROPIC_BASE_URL ANTHROPIC_API_KEY ANTHROPIC_AUTH_TOKEN
docker compose up --build -d
```